Care coordinators at a home health agency want to talk through patient cases with Claude Fable 5 in an ordinary conversation, and their manager expects a long project to change retention settings first. Chat on a HIPAA-ready Claude Enterprise plan fits this need without that work. It is an Eligible Service under Anthropic's Business Associate Agreement (BAA), which means the BAA covers that configuration. Chat also runs with standard retention, so it can access Covered Models, the models such as Claude Fable 5 that require 30-day data retention, with no configuration change. The manager does need to confirm two prerequisites: the agency has signed the BAA, and HIPAA readiness is activated on its Enterprise plan. If the organization hasn't activated HIPAA readiness, that step comes before coordinators enter patient details.